# Troubleshooting: CMEK and workspace retention on Claude Platform

These entries cover customer-managed encryption keys (CMEK) and data retention settings.

**"I can't attach a key to my Legacy ZDR workspace."**
Legacy zero data retention (Legacy ZDR) and CMEK can't share a Claude Platform workspace. A key encrypts stored data, while Legacy ZDR means that Anthropic doesn't store your prompts or responses. To use a key there, go through CMEK setup. Its attach step is where you switch the workspace to Standard data retention, attach the key, and accept the data retention terms.

**"A team on Claude Enterprise runs CMEK with ZDR. Why is my case different?"**
The rule differs by product. On Claude Enterprise, an organization can use CMEK and Claude Code ZDR together. The restriction you met concerns Legacy ZDR workspaces on Claude Platform.

**"I attached a key and now I can't turn off data retention."**
This is expected behavior. A workspace with an attached key can't have its retention turned off. The fix is to create a new workspace that doesn't retain data and move your traffic over to it.

**"Requests that never specified a workspace are under retention."**
Check whether your Legacy ZDR organization attached its key to the default workspace. With a key on the default workspace, retention can't be turned off there, and requests from people who didn't choose a workspace get no exception.